A product manager for a language-learning app has two tasks open. One is turning an agreed design into a working settings screen. The other is choosing which customer complaint deserves the next release. Short on time, he is tempted to give both to Claude and accept what comes back.

Claude Academy's "AI Fluency for builders" course offers a rule of thumb for this choice: delegating implementation is usually safe, and delegating judgment is usually not. Building the agreed screen is implementation, so it is the better candidate to hand over. Picking the complaint that matters most is judgment, so he should usually keep it. Both halves of the rule say "usually", so it guides the decision without settling every case. It is a key takeaway of the first lesson, which teaches builders to decide if, when and where to delegate to AI.